`client.beta.agents.create()` defines an agent for Claude Managed Agents (beta) in the Python SDK. The `id` and `version` that it returns are then passed to `client.beta.sessions.create()` to start a session. In this example `client` is the SDK client, `environment` is an existing environment object, and `agent_toolset_20260401` is the built-in toolset.

```python
agent = client.beta.agents.create(
    name="Task Runner",
    model="claude-opus-5-6",
    tools=[{"type": "agent_toolset_20260401"}],
)

session = client.beta.sessions.create(
    agent={"type": "agent", "id": agent.id, "version": agent.version},
    environment_id=environment.id,
)
```